**Q: Where does registry-browser get its list of registries? I assume it's the plugin's config file.**

That's right. In the Legal Builder Hub plugin from Anthropic's anthropics/claude-for-legal repository, the registry-browser skill begins by loading this file and reading the watched registries from it:

```
~/.claude/plugins/config/claude-for-legal/legal-builder-hub/CLAUDE.md
```

The watched registries are the collections of community legal skills that the skill searches. This same `CLAUDE.md` is where the plugin stores your configuration, and the plugin's README says the file survives plugin updates. Loading it is the first thing the skill tells Claude to do, ahead of fetching indexes or running a search.